Many asset inventories are incomplete, out of date or hard for an agent to access, and a sample of 10 can test one. Take hosts, services or cloud accounts that appeared in last week's alerts, search the inventory for each, and tally four things: whether it is listed, whether a current owner is named, whether its function is described, and whether its connections are shown. Anthropic's Michael Moore gives this as the first step toward an evergreen estate map, a complete and current map of assets.